**The Python one-liner for the tau2-bench sanity check**

This one-liner from Anthropic's eval-audit-and-sweep skill ("Picking the Right Model" workshop) reads the pre-sweep sanity check from file instead of from the terminal panel. It picks the last entry of the sorted `data/simulations/*/results.json` glob, sums `completion_tokens` over the first simulation's assistant messages, and prints the file, the output tokens and `agent_cost`. The `(m.get('usage') or {})` part handles messages without usage.

```bash
python3 -c "import json,glob; p=sorted(glob.glob('data/simulations/*/results.json'))[-1]; d=json.load(open(p)); s=d['simulations'][0]; out=sum((m.get('usage') or {}).get('completion_tokens',0) for m in s['messages'] if m.get('role')=='assistant'); print('file:',p); print('output_tokens:',out); print('cost:',s['agent_cost'])"
```